**Our refusal and fallback handling has worked for ages. Turning on Resumable Messages shouldn't touch it, should it?**

It does touch it. Resumable Messages, a Claude API beta enabled under the header `resumption-2026-10-08`, has refusal rules of its own. For a request that enables it, those rules win wherever they differ from the general refusals and fallback rules.

They apply in two situations: at a `refusal` stop, and whenever the request uses server-side fallback. Review both code paths. For example, the resumption token replaces the fallback credit token, and a request that resumes a paused turn doesn't fall back on the server side.